**Half our services use the Anthropic C# SDK, half make plain HTTP calls. One tracing recipe for both?**

*I want Claude API spans attached to our OpenTelemetry traces everywhere.*

There are two recipes, chosen by how the request is sent. A service on the Anthropic C# SDK makes its call inside one of its own spans, which in .NET means inside an activity started from an `ActivitySource`:

```csharp
var source = new ActivitySource("MyService");

using (source.StartActivity("summarize_issues"))
{
    var message = await client.Messages.Create(parameters);
}
```

Add `"MyService"` to the tracer provider with `AddSource`, next to `com.anthropic.sdk.csharp*`.

A service that uses raw HTTP or another client injects the active span's trace context into the request headers itself:

```csharp
new TraceContextPropagator().Inject(
    new PropagationContext(Activity.Current?.Context ?? default, Baggage.Current),
    request,
    (carrier, key, value) => carrier.Headers.Add(key, value));
```